**Developer portal availability for connector submissions**

The developer portal at claude.ai/directory/manage is always open for new submissions to Claude's Connectors Directory. An author with any paid Claude plan submits a remote MCP server or MCP App there by selecting **Submit new** and choosing **MCP connector**. The portal stays open regardless of review timing, which for submissions that get a review from a person varies with queue volume.